**Annotated trace: one tool call with thinking on Claude Opus 4.8**

The trace follows a shipping assistant on the Claude API with thinking and prompt caching enabled.

```text
Request 1   User:      Where is my parcel?
Response 1  Assistant: [thinking 1] [tool_use]

Request 2   User:      Where is my parcel?
            Assistant: [thinking 1] [tool_use]
            User:      [tool_result, cache breakpoint]
Response 2  Assistant: [thinking 2] [text]
```

**Response 1.** Thinking 1 is generated now. It counts toward this request's `max_tokens`, uses the context window and is billed as output.

**Request 2.** Sending the tool result is the moment the history gets cached, and thinking 1 is included. The breakpoint sits on the tool result because `cache_control` can't be placed on a thinking block; the block is cached as part of the content before that later breakpoint. Thinking 1 no longer counts toward `max_tokens`. That limit now applies to what this request generates, including thinking 2.

**Later requests.** Whenever thinking 1 is read from the cache, it counts as input tokens, even though the developer doesn't see it again.

**If thinking 1 goes away.** Clearing or dropping a block makes cached messages miss from that block onward. Cached tools and system prompt are kept. Here the miss would start at the first assistant message and run through everything after it.

**With more tool calls.** Interleaved thinking places thinking blocks between tool calls. A strip or a drop in such a history can therefore invalidate more of the cache.